# Troubleshooting: a Claude Code plugin marketplace won't clone or refresh

Claude Code clones plugin marketplaces and refreshes them from their remotes. Match your symptom to one of the environment variables below.

**The clone times out.** Cloning or refreshing a marketplace gets 120000 milliseconds by default. A large repository or a slow connection can need more, so raise `CLAUDE_CODE_PLUGIN_GIT_TIMEOUT_MS`.

**The machine has no SSH key for `github.com`.** This is common on CI runners and in containers. With `CLAUDE_CODE_PLUGIN_PREFER_HTTPS` set to `1`, GitHub sources written in `owner/repo` shorthand are cloned over HTTPS rather than SSH. The setting covers plugin install and update, `/plugin marketplace add`, and `/plugin marketplace update`.

**The machine is offline or airgapped.** When a refresh can't reach the remote or can't authenticate to it, a re-clone would fail for the same reason. Set `CLAUDE_CODE_PLUGIN_KEEP_MARKETPLACE_ON_FAILURE` to `1`, and Claude Code skips the re-clone attempt and goes on using the checkout it already has.

**You can't find the checkout on disk.** The plugins root is `~/.claude/plugins` unless `CLAUDE_CODE_PLUGIN_CACHE_DIR` overrides it. The name is misleading: the variable sets the parent directory, and both the marketplaces and the plugin cache sit in subdirectories beneath it.

For a slow link without an SSH key, on macOS, Linux or WSL:

```bash
export CLAUDE_CODE_PLUGIN_GIT_TIMEOUT_MS="300000"
export CLAUDE_CODE_PLUGIN_PREFER_HTTPS="1"
claude
```

Values exported this way last for that terminal session only. Add the lines to your shell profile to keep them.